**I'm setting up a fresh environment for single-cell work with scvi-tools. My understanding is that I should be on at least scvi-tools 1.0 and torch 2.0. Have I got that right?**

Yes, those two minimums match what the scvi-tools troubleshooting guide in Anthropic's bio-research plugin recommended as of late 2024. The guide also gave floors for scanpy and anndata, so the full list has four entries:

```
scvi-tools>=1.0.0
scanpy>=1.9.0
anndata>=0.9.0
torch>=2.0.0
```

Each line is a minimum, written with `>=`: scvi-tools 1.0.0 or later, scanpy 1.9.0 or later, anndata 0.9.0 or later, and torch 2.0.0 or later. Keep the date in mind, since the guide labels these as its recommendations as of late 2024.